`mcpFileUploadsEnabled` and `mcpFileDownloadsEnabled` are the two settings that control file transfers with managed Model Context Protocol (MCP) servers in Claude Desktop on third-party (3P). The first, `mcpFileUploadsEnabled`, turns on sending files to the http servers in `managedMcpServers`. The second, `mcpFileDownloadsEnabled`, turns on saving the files those servers return. Sending and saving are each off by default.